**`VERTEX_REGION_CLAUDE_*`**

The `VERTEX_REGION_CLAUDE_*` variables are per-model region overrides for Claude Code on Google Cloud's Agent Platform, and they also apply when traffic passes through an LLM gateway, the proxy an organization runs in front of the provider. Set the matching variable for each model that the gateway serves from a region other than the one in `CLOUD_ML_REGION`. For example:

```bash
export CLOUD_ML_REGION=us-east5
export VERTEX_REGION_CLAUDE_4_6_SONNET=europe-west1
```

The exact name for each model appears in Claude Code's environment variables reference.